**Smoke test scheduled right after the internal org is created**

*Our deploy script fires a few test calls at every new Claude organization. The Verification Portal just created our employees' org for EFS and says it copies ZDR there. Let the script run?*

Pause it. An internal organization is the separate organization for your staff's use of Claude under Enterprise Frontier Safeguards (EFS, in beta). When the portal says that it copies zero data retention (ZDR) to the one it created, wait until Legacy ZDR is on there. Any request sent from the organization before that point is retained, and a test call is a request like any other.

The wait applies only to the new organization. Your other organizations, including the one that carries customers' traffic, aren't affected.